**I stored `expires_in` as the expiry date and everything looks expired**

*Isn't that field a timestamp? Linked billing refresh, Python, status 200.*

It's a duration that you add to a start time. After a `200` refresh in Linked billing (Claude Platform OAuth, beta), save both new tokens and compute both expiries in Unix seconds from the clock reading taken just before the request was sent:

```python
issued_at = int(time.time())  # before the request
...
tokens = ConnectionTokens(
    refresh_token=body["refresh_token"],
    access_token=body["access_token"],
    expires_at=issued_at + body["expires_in"],
    refresh_expires_at=issued_at + body["refresh_token_expires_in"],
)
```

The refresh token you sent has been replaced, so storing the new one is essential. While you debug, printing this object is safe in one respect: Anthropic's `ConnectionTokens` dataclass declares both token fields with `field(repr=False)`, so the printed form shows the expiries without revealing the tokens.